When the engineers who built a Claude API integration leave an organization and its key still authenticates requests, the key may be a legacy workspace key. That type of Claude Platform Developer API key belongs to no user and no service account, so the departure of the people who configured it does not stop it. Better security and better observability are the reasons to replace one. A personal key, for comparison, stops working once its owner leaves the organization or is removed from it.